Event payloads in MCP Events, a Beta extension of the Model Context Protocol, are untrusted data. A payload is the content delivered with an event, and it originates in an external system, so it can carry prompt injection. A client should give payloads the same treatment it gives tool results. In practice this means sanitizing or sandboxing a payload before any of it reaches a model.